Ten to 60 seconds is the typical length of a TRES Finance cost basis calculation for a small organization, and a large one may wait minutes, by the estimate in the tres-cost-basis skill. A successful trigger therefore does not mean results are ready. Claude is instructed to hold back both results and report downloads, giving the user a short wait message during `IN_PROGRESS`, until it sees `DONE` from `costBasisGetStatus`. The skill summarizes the start of the loop this way:

```
1. Trigger → success: true
2. Poll costBasisGetStatus every ~10 seconds
```